Moving money is outside what Claude can do when it is connected to a company's books in this way, and so are creating, modifying and deleting records. A user may ask about a supplier invoice, for example, but cannot have Claude edit or pay it. These restrictions define the Pennylane connector, the read-only link between Claude and Pennylane, an accounting and financial management platform.